Besides working on an unpacked folder, `scripts/comment.py` in the anthropics/skills docx skill accepts a `.docx` file directly. The command gives the input document, the comment text and, after `-o`, the name of the output file. The skill's example adds the comment "This cap is too low" to `contract.docx` and writes the result as `annotated.docx`.

```bash
python scripts/comment.py contract.docx "This cap is too low" -o annotated.docx
```